**Q: There's an expiry time on Claude message batches? How far out is it?**

A batch in the Message Batches API has an `expires_at` timestamp alongside `created_at`. In the example output of the Claude Cookbook's batch processing tutorial (October 8, 2024), the two were exactly 24 hours apart: the batch was created at `2024-10-08 00:46:30.694748+00:00`, and its expiry was `2024-10-09 00:46:30.694748+00:00`. That figure comes from one example run, so read the value on your own batch with the Python SDK's beta `retrieve` method:

```python
import anthropic

client = anthropic.Anthropic()

batch = client.beta.messages.batches.retrieve(batch_id)
print(f"Created: {batch.created_at}")
print(f"Expires: {batch.expires_at}")
```

Here `batch_id` is the `id` you received when creating the batch.